**I thought the extra maintainer approval in Claude Approvals was only a fork thing. Why is it needed on a PR from someone who lacks write access?**

It covers both cases. Claude Approvals applies the same requirement to a pull request from a fork and to a pull request opened by a person without write access. Outside observe mode, if a rule in the policy file covers a changed file, the **Claude Approvals** check can pass only after a maintainer approves. A maintainer is someone with write access to the repository, and the approving maintainer must be someone other than the opener.

Both conditions matter. The requirement applies when a rule covers at least one changed file, and it applies outside observe mode, where the check would otherwise end neutral. Ask someone with write access to review and approve.